**Getting Claude to track where it finds information**

To have Claude keep track of the places in a provided document that its answer draws on, a developer extends the message's document block with two fields. One names the document, and the other switches tracking on. This Python block, for Claude on Google Cloud's Vertex AI, includes both:

```python
{
    "type": "document",
    "source": {
        "type": "text",
        "media_type": "text/plain",
        "data": article_text,
    },
    "title": "earth article",
    "citations": { "enabled": True }
}
```

The two fields are `title` and `citations`, and together they enable the citations feature.